**Q: Raised effort one notch on a Claude model during cost tuning. How do I tell it did anything?**

Compare realized thinking tokens before and after the step. In a search over Claude model × effort combinations, each model forms a row and each move to higher effort is a step right. Credit that step only once you've confirmed that the thinking tokens actually spent changed. If they didn't, the effort dial is dead for that model family. Every further higher-effort cell in the row is then the same cell at a higher price, so treat the row as exhausted and stop running it. A small score bump is no substitute for this check, because a single eval pass can move several points on sampling alone.